**Troubleshooting: a Python request for Claude Managed Agents events never returns**

*Symptom.* A script that reads a Managed Agents session's events over raw HTTP receives response headers and then blocks, even though a timeout was set.

*Check the URL first.* Two endpoints differ only by a suffix. `GET /v1/sessions/{id}/events` is the polling endpoint: a plain paginated GET, with `limit` (default 1000) and `page` as query parameters, that answers immediately and never acts as a long-poll. `GET /v1/sessions/{id}/events/stream` is the streaming endpoint, which delivers real-time Server-Sent Events over a long-lived connection that the server keeps open with periodic heartbeats. If code that expects a finite list calls the stream, it looks hung after the headers.

*If the URL is correct.* A hang after headers on the paginated endpoint then points to a server-side stall. Report it. It is not a client-configuration problem to be solved by tuning settings.

*Why the timeout did not fire.* In `requests` and `httpx`, settings such as `timeout=(5, 60)` or `httpx.Timeout(120)` are per-chunk read timeouts. The clock restarts each time a byte arrives. Heartbeats, a wedged chunked-encoding body, or a misbehaving proxy can supply just enough bytes to block the call indefinitely. Neither library includes a total wall-clock timeout.

*How to bound the wait.* Enforce the deadline outside the HTTP library. Track `time.monotonic()` at the level of the poll loop, and break or cancel when one request runs past the time you allow it. A watchdog thread can do this, as can `asyncio.wait_for()` wrapped around an async httpx call.